**Decision guide: where does the browser go when connector sign-up with Claude goes wrong?**

This guide is for authorization servers that support sign-up from a connector, part of the signing in with Claude beta. "Claude's request" is the authorization request that Claude sent you and that you saved under a random value. "Your sign-in request" is the one you sent to `auth.claude.com`, with that random value as its `state`. These questions separate the outcomes.

**Is the callback unrecognized?** If the returned `state` matches neither a saved request nor a flow that your product started, send the browser to an error page on your own site. Do the same if `iss` is missing or wrong. Claude's `redirect_uri` is the wrong destination in both cases.

**Is Claude's request too old?** If you saved it more than 30 minutes before the redirect would happen, skip the redirect, because Claude refuses it. Tell the person to connect again from Claude.

**Did your sign-in request fail for a reason other than `access_denied`?** Stay on your site, retain Claude's request, and offer a retry. A repeated failure goes back to Claude with `error=server_error`.

**Did the person reach your permission screen and say no?** That screen is where the person allows or refuses a client's access to their account with you. A refusal goes back to Claude with `error=access_denied`.

Whenever the answer sends the browser back to Claude, take the `redirect_uri` and the `state` from Claude's saved request. The random value that you used as your own `state` belongs only to your sign-in request.